Tomás runs IT for an architecture studio that uses Claude Desktop through Vertex AI, as a third-party deployment. He never configured any models, and after an update a new hire, who has not yet saved a model choice, starts on a newer one than the team's written workflow describes.

Claude Desktop v19.39161.7 (2026-12-21) changed this default. It applied to new sessions with no saved model, where the `inferenceModels` setting is unset and the provider gives no model list, as with Vertex AI, Bedrock Mantle, Foundry and some sign-in methods. Those sessions started on what `opus` now means, or on `sonnet` with Foundry. The same release had pointed `opus` at Opus 5.6 and `sonnet` at Sonnet 5.6, except in some Amazon Bedrock regions and with Bedrock Mantle while it lacks them. To keep the older model, Tomás lists it in `inferenceModels`.